The directors of a family-owned trucking firm gathered by phone on short notice and agreed to waive the usual advance announcement. The corporate secretary is unsure which basics she should have ready before drafting begins.

Once the meeting is identified, the board-minutes skill in Anthropic's corporate-legal plugin has Claude confirm or fill in four items:

- **Meeting type:** the full Board of Directors or a named committee.
- **Date and time.**
- **Location or platform:** an in-person address, Zoom, Teams or telephonic.
- **Called by / Notice:** whether proper notice was given or was waived.

For her meeting the answers are full board, telephonic, and notice waived, plus the date and time. The skill notes that a waiver of notice is a common exhibit to minutes.